We have a pile of transaction tags in Tres Finance. Am I going to get quizzed on every single one when I set up income and expense mappings with the Claude Code skill?

Mostly not one by one. The tres-erp-rule-suggestions skill in the TRES Finance plugin has Claude ask about groups of tags so the conversation stays efficient. For deposit tags it asks something like "These deposit tags — each maps to its product liability account?" For clearing tags it asks "These clearing tags (SWAP, BRIDGE, INTERNAL TRANSFER) — all to Swap Clearing?" Expense tags with matching accounts in the chart of accounts get a similar confirmation. Tags with no obvious account match are flagged so you can clarify them.